**Pydantic support in the Anthropic Python SDK**

Pydantic is a Python library for data models, and the Anthropic Python SDK (anthropic-sdk-python) extended its support for it in two 2023 releases. Version 0.3.10, released 2023-08-16, added support for Pydantic v2. Version 0.3.14, released 2023-10-11, followed with forwards-compatible Pydantic methods, which were listed as a feature of the client.